Marta manages quality at a stamping plant, and her inspectors keep handing in defect write-ups that say little more than "bad parts, see lot." She wants each one to be a complete record.

The `ncr-writeup` skill in Anthropic's Claude for Manufacturing plugin, found in the `anthropics/claude-plugins-official` GitHub repository, writes the nonconformance report (NCR) for her. The report states what was found and measured. It names the specific requirement violated, cited to its document and a locator inside that document. It gives how many parts are actually suspect and explains why that scope was chosen rather than a narrower one. It also records where every one of those parts physically is, across all five locations. Marta describes the finding in plain words, for example "we found bad parts," and the skill picks it up. The plugin is a reference implementation that is not actively maintained.